**The Shift+Tab cycle in the Claude Code CLI**

A running Claude Code session in the terminal is always in one permission mode, which sets what Claude may do without a prompt. Pressing `Shift+Tab` moves the session to the next mode in a cycle.

The core of the cycle is `default`, then `acceptEdits`, then `plan` where it is available. A session that is in `auto` goes to `default` on the first press. Sessions in which `/plan` opens a sidebar skip `plan`.

The status bar names whichever mode is active:

| Mode | Status bar text |
| :- | :- |
| `default` (Manual) | `⏸ manual mode on`, in gray |
| `acceptEdits` | `⏵⏵ accept edits on` |
| `plan` | `⏸ plan mode on` |
| `auto` | `⏵⏵ auto mode on` |
| `dontAsk` | `⏵⏵ don't ask on` |
| `bypassPermissions` | `⏵⏵ bypass permissions on` |

Three modes have their own membership rules. `auto` is part of the cycle whenever auto mode is available, and landing on it changes the mode with no confirmation prompt. `dontAsk` has a status bar label but no place in the cycle; you set it with `--permission-mode dontAsk`. `bypassPermissions`, intended for isolated containers and VMs only, is added once the session has been started with `--permission-mode bypassPermissions`, `--dangerously-skip-permissions` or `--allow-dangerously-skip-permissions`, or with `permissions.defaultMode: "bypassPermissions"` in user, `--settings` or managed settings. The `--allow-` flag puts the mode in the cycle while leaving it inactive.

When they are enabled, `bypassPermissions` and `auto` occupy the last positions, in that order. With both present, the route to `auto` passes through `bypassPermissions`.